For bedrock-runtime, listed as Amazon Bedrock (bedrock-runtime), threshold compaction is a beta available through the Messages API alone. The feature swaps older context for a summary when input tokens reach a trigger. It works there with:

- Claude Fable 5.2, 5.1, 5
- Claude Mythos 5.2, 5.1
- Claude Opus 5.6, 5.5, 5, 4.8, 4.7, 4.6
- Claude Sonnet 5.6, 5.5, 5, 4.6
- Claude Haiku 5.5